**Q: Four benchmark jobs run side by side in my `claude-opus-5-6` agent. Each yields a warm-up score right away and full numbers later. Where does each piece belong?**

**A:** With async tools on the Claude Messages API, both belong in late results, the `tool_result` blocks that you send after a call's first `status: "running"` result. Keep the warm-up score out of that first result. Content that reads like a final outcome can lead your `claude-opus-5-6` agent to treat the call as finished, so the first result should be short and say that the benchmark is still running, with its job ID.

Because several calls run at once, repeat the ID in each late result, as in `bench-3: 412 requests per second`. That can help Claude tell which call the output came from.